Lena is writing the TypeScript code that draws pick-one fields in her Model Context Protocol (MCP) client. Some servers send plain values and others send values with labels. She would like one function parameter type that accepts either.

MCP proposal SEP-1330, created on 2025-08-11, defined a union for this:

```typescript
export type SingleSelectEnumSchema =
  UntitledSingleSelectEnumSchema | TitledSingleSelectEnumSchema;
```

Both varieties have `type: "string"` and optional `title` and `description` fields, so Lena can handle those parts once. They differ in how the options are listed. The untitled variety has `enum: string[]`, and the titled variety has `oneOf`, an array of objects with `const` (the value) and `title` (the display name). The legacy form with `enumNames` is not part of this union.

SEP-1330 is Final and omits later protocol changes, so she should compare her types with the current MCP specification.